While building a biography database in Java, a developer marks the year of death as not mandatory, since many subjects are alive. Inspecting the generated schema, she finds the field still listed as required:

```java
@JsonProperty(required = false)
public String deathYear;
```

This is how structured outputs work in the Claude Java SDK. A JSON schema derived from a class always marks all of its properties as required, and the `false` value in `@JsonProperty(required = false)` is ignored. That annotation setting cannot make a field optional.

One way to handle the empty case is to keep the field required and state, in a description, what it should contain for living people. The Jackson annotation `@JsonPropertyDescription` adds that text to the schema:

```java
@JsonPropertyDescription("The year the person died, or 'present' if the person is living.")
public String deathYear;
```

Her code then treats `present` as meaning that no death year applies.